**Which Claude Sonnet 5.6 reference answers which question**

Developers evaluating Claude Sonnet 5.6 (`claude-sonnet-5-6`) tend to ask several different questions, and Anthropic answers each one in a different place.

*"How was this model evaluated for safety?"* Read the system card. The system card for Claude Sonnet 5.6 records the safety evaluations and the deployment decisions for the model.

*"What instructions does the model have on claude.ai?"* Read the published system prompt. Anthropic's system prompts release notes include the system prompt that Claude Sonnet 5.6 uses on claude.ai and in the Claude apps. The names are easy to confuse: the system prompt is text the model uses in those products, while the system card is a document about the model's safety testing and deployment.

*"Can my program look up what a model supports?"* Yes, through the Models API. It lets code query a Claude model's limits and capabilities, which suits an application that wants those values programmatically instead of from a reference table.

*"Why does my request return a 400 error?"* Start with "Request requirements" in the Claude Sonnet 5.6 migration guide. It covers settings that can fail on this model, such as forced tool use, prefill, and sampling parameters.

*"My settings look fine, but a multi-turn conversation still fails. Why?"* Turn to the topic of preserved thinking. It explains why changing earlier turns can yield a 400 error when your request sends back thinking blocks, the parts of earlier responses that hold the model's thinking.